**Decision guide: does the Mergify plugin match your task?**

The Mergify plugin, made by Mergify and listed in the Claude marketplace, is a set of skills for the Mergify CLI (command-line interface). Two questions show whether a task falls within what its listing describes.

**First, do you want to work from the terminal?** The plugin's skills exist so that Mergify can be managed there directly, through its CLI. If the terminal is where you want to handle Mergify, the plugin is aimed at that way of working.

**Second, is the task in one of the five listed areas?**

- If the task concerns a merge queue, it is covered. Managing merge queues is the first item that the listing names.
- If you are working with stacked pull requests (stacked PRs), that is a listed area as well.
- If the problem is a flaky test, or the job involves quarantine, it belongs under Test Insights. The listing places both flaky tests and quarantine under that name.
- If you need to manage merge protections, the skills include them.
- If the task involves Mergify configuration, it falls in the fifth and last area named.

When both answers are yes, the task matches the plugin's description in the Claude marketplace, which reads in full: "Skills for the Mergify CLI: manage merge queues, stacked pull requests, Test Insights (flaky tests, quarantine), merge protections, and Mergify configuration directly from the terminal."